`claude-opus-5-6` is the model ID of Claude Opus 5.6, which Anthropic launched on December 21, 2026. The model was built for long-running agentic coding and knowledge work. Its launch price was $4 USD per million tokens (MTok) of input and $20 USD per MTok of output. One condition came with it: Claude Opus 5.6 requires 30-day data retention, unless the organization is eligible to use the model with zero data retention (ZDR). Organizations that use ZDR, and those that reach Claude through a cloud platform, need to check that they meet the data retention requirement.